**My understanding is that the playground skill in claude-plugins-official is most useful when something is awkward to describe in words. Is that right?**

Yes. The playground skill in Anthropic's claude-plugins-official repository is meant for cases where a user asks for an interactive playground, explorer or visual tool for a topic. It singles out one situation in particular: when the input space is large, visual or structural and hard to express as plain text. A playground here means a self-contained HTML file with controls, a live preview and a prompt to copy, so the user can settle on choices by adjusting them visually and then paste the resulting prompt into Claude instead of typing out every detail.